**Identifying a caller that has no Anthropic account in the compliance activity feed**

Some actions listed by `GET /v1/compliance/activities` in the Claude Compliance API come from callers that hold neither an Anthropic-provisioned account nor a service account. A trusted provider vouches for such an identity instead, and the record names that provider as `aws`, `azure`, `gcp` or `oidc` inside a `provider` object. To learn who the caller was, read `subject`, the identifier the provider verified; expect its format to vary by provider, and expect it to be absent or null at times, as `ip_address` and `user_agent` can be. The actor type carrying all of this is `federated_actor`.